**Q: I heard Claude can work inside Google Docs now. Is that out yet, and do I need an Enterprise plan for it?**

It is available as a public beta, and you don't need Enterprise. On October 6, 2026, Anthropic announced that the Claude for Google Workspace add-on was in public beta on all paid plans. The add-on lets Claude work inside three Google apps: Docs, Sheets, and Slides. Because the announcement covered every paid plan, the beta was not restricted to a single tier such as Team or Enterprise. The label at that date was beta, so the October 6 announcement marked the public beta of Claude for Google Workspace and not a general release.